A quality engineer at a machine shop is used to tools that finish a job, drop a file in a folder and say "done." She wants to know where the paperwork will end up when she asks Claude to chase a bad batch of purchased bar stock through to a search for a new supplier.

In the Claude for Manufacturing plugin, the `supplier-escape-to-alternate-source` skill tells Claude to print every document it produces in the reply, in full. Saving a copy as well is fine, as Word or Excel, and never as `.txt`. Producing a file instead of the reply is not allowed. The skill's reasoning is that the person reads the reply, and every delimited block and outbound check lives there, so "a document only on disk has been neither seen nor checked."